A safety classifier, in Claude Platform terms, is a check with two targets: the request an app sends and the response that comes back. If it declines, the outcome is called a refusal. The refusal is delivered as a normal response, and it ends at one of two points. It can end before any output, leaving no answer at all, or partway through the output, leaving only part of one.